Dana's weekly metrics page stopped refreshing after she shared it publicly. A Claude Code cloud scheduled task (research preview) maintains this artifact, a page that Claude published, in Accept edits mode. In runs started by the schedule or **Run now**, Claude republishes an existing artifact without asking only when all of these hold:

- Dana can edit it, and it belongs to her own organization.
- She owns it, if the publish carries more than the page, such as supporting files.
- It isn't shared publicly.
- If it's shared with specific people or her organization, viewers don't automatically see each new version.
- The publish doesn't force over a newer version.
- The publish declares no runtime capabilities.
- The existing page holds no grant reaching beyond the page, such as connector calls.

Public sharing broke the third condition. Otherwise, Claude either asks first or can't make the change. These rules don't apply in auto mode.